`advisor()` is presented in Anthropic's Haiku coding block as a call with no parameters. The block, a system prompt for Haiku executors such as Claude Haiku 4.5 using the Claude API's beta advisor tool on mostly coding work, opens like this:

```text
Consult a stronger reviewer who sees your full conversation transcript.

No parameters. When you call advisor(), your entire history (task, every tool call and result) is automatically forwarded. The advisor sees exactly what you've done.
```